**Remove gateway (Claude Tag)**

**Remove** is the row action in Claude Tag's **Gateways** table that disconnects a gateway, a service you run between Claude and your internal systems. Click it in the gateway's row, then confirm with **Remove gateway**. Claude stops using the gateway immediately. One caveat applies: an identity token issued before the removal remains valid until it expires, which happens within 10 minutes.